**How to page through spend limit increase requests with curl (Claude API)**

This procedure retrieves spend limit increase requests from the Claude API one page at a time, using `GET /v1/organizations/spend_limit_increase_requests`.

**Step 1: Request the first page.** With an API key in the `ANTHROPIC_API_KEY` environment variable, run:

```bash
curl https://api.anthropic.com/v1/organizations/spend_limit_increase_requests \
    -H 'anthropic-version: 2026-10-21' \
    -H "Authorization: Bearer $ANTHROPIC_API_KEY"
```

This call sets no `limit`, so the default of 20 applies.

**Step 2: Read the two response fields.** The requests themselves arrive in `data`, an array of `SpendLimitIncreaseRequest` objects. Beside it is `next_page`, whose value is either a string or null.

**Step 3: Choose a page size.** The optional `limit` query parameter takes a number from 1 to 1000. A larger value means fewer calls for a long list.

**Step 4: Pass the cursor back.** When `next_page` is a string, send it as the `page` query parameter of the next call. The cursor is opaque, so copy it exactly as received; it is not a page number that can be incremented. Below, the shell variable `NEXT_PAGE` holds that string.

```bash
curl -G https://api.anthropic.com/v1/organizations/spend_limit_increase_requests \
    --data-urlencode 'limit=100' \
    --data-urlencode "page=$NEXT_PAGE" \
    -H 'anthropic-version: 2026-10-21' \
    -H "Authorization: Bearer $ANTHROPIC_API_KEY"
```

**Step 5: Stop at null.** Repeat step 4 with each new cursor. A null `next_page` leaves no cursor to send, so the loop ends there.